The top-level `id` of a Claude Managed Agents webhook event, read as `event.id` and equal to the `webhook-id` header, identifies the event and not the individual delivery. An endpoint can receive the same event more than once, and every attempt carries this same value, which makes it the key for deduplication. In the Python SDK with Flask, using the beta webhooks binding:

```python
event = client.beta.webhooks.unwrap(
    request.get_data(as_text=True),
    headers=dict(request.headers),
)
if event.id in seen_event_ids:
    return "", 204
seen_event_ids.add(event.id)
```

Here `seen_event_ids` is the application's own record of handled events.